A total of 121 operations, spread over 70 path templates, make up the Zoom Rooms API as the Zoom plugin counts it. They fall into 10 tags of uneven size. Room Apps has 1 operation, Zoom Rooms Devices 2, Zoom Rooms Account 4 and Visitor Management 6. Zoom Rooms Calendar and Zoom Rooms Tags have 7 each, and Zoom Rooms Location has 10. The three biggest are Zoom Rooms with 20, Zoom Rooms Content with 31 and Workspaces with 33. These counts appear in `rooms.md`, a reference in the partner-built Zoom plugin in anthropics/knowledge-work-plugins.